**Every Friday I lose an afternoon skimming engineering blogs so I can tell my team what moved. Could Claude Managed Agents take that over, or would I be building from scratch?**

You can start from a template. The Field monitor quickstart for Claude Managed Agents scans software blogs for a topic and writes a weekly what-changed brief. Its console key is `field-monitor`, and the agent carries the same string as its template tag.

The quickstart consists of an agent definition and a deployment. The agent runs on `claude-opus-5-6`, searches for posts about your topic, groups them by theme and writes a dated digest page to Notion. The deployment, named `Weekly field digest`, runs that agent on a cron schedule once a week.